Getting from complex business context to an agent that is ready for production involves several stages: a grounded blueprint first, then implementation, evaluation, and optimization. Cresta offers a tool that leads teams through those stages once they have described, in natural language, the agent they want. Anthropic's October 5, 2026 article on Cresta calls this tool a natural language agent builder, and its name is Conductor.